Partial saves do not happen when a Claude IP allowlist is replaced: every change in the request is stored, or none is. After a success, the response holds the ranges sorted as text and a fresh version:

```json
{
  "ip_ranges": ["198.51.100.0/24", "2001:db8::/48", "203.0.113.0/24"],
  "ip_ranges_version": "689c039da40902589d41bbc4bfddb1afce63a936dfdc53d9a5243dd68cab4c91"
}
```

Those are two of the response's fields. The Anthropic Python SDK call behind this beta Admin API write is `client.beta.organization.ip_allowlist.update(ip_ranges=[...], ip_ranges_version="...")`, which expects ranges in the allowlist's entry format.